Sometimes a self-install of Claude for Outlook will not finish even after the user signs in to the listing page with the Microsoft account they use in Outlook. The organization may be restricting who can install Outlook add-ins. The Microsoft 365 administrator can resolve this in two ways: by deploying the add-in to the organization, or by giving the user the Exchange Online role that permits installing from the store, named My Marketplace Apps.